Milestone Tracking, Step 2 of the deal-tracker skill in Anthropic's investment-banking plugin (repository anthropics/financial-services), gives every milestone the same four columns: Target Date, Actual Date, Status and Notes. The Status column takes one of four values, which are On Track, At Risk, Delayed and Complete. The table is kept per deal, with one row for each milestone.